**Four questions newcomers ask about third-party MCP servers and the Claude API**

*Who builds the remote MCP servers that Claude can connect to?*

Several companies have deployed them. A remote MCP server offers tools and services over the MCP protocol, and a developer working with the Claude API reaches one by using Anthropic's MCP connector API.

*Anthropic's Claude Platform documentation shows a list of example servers. Are those Anthropic products?*

No. The listed examples are third-party services that were designed to work with the Claude API. Anthropic neither owns them nor runs them, and a place on the list is not an endorsement.

*The service I need isn't among the examples. Is the list complete?*

It is only a set of examples. Hundreds of additional MCP servers can be found on GitHub at https://github.com/modelcontextprotocol/servers. Wherever you discover a remote server, connect only if you trust it, and look over its security practices and terms first.

*After connecting, are a remote server's tools triggered differently from my other tools?*

They are not. Triggering behavior refers to when a tool gets used, and the tools of a remote MCP server that has been connected through the MCP connector follow the same triggering behavior as any other tool available to Claude. A developer who already understands when ordinary tools are triggered on the Claude API does not need a second set of rules for tools that arrive from a remote MCP server.